A coding agent built on the Claude API works through large refactors, reading files and running tests for hours. By midday its history holds hundreds of old file listings and test outputs that no longer matter. The developer's workaround is to kill the session and start a fresh one, which interrupts the work.

Context editing on Claude Platform removes the need to restart. It deletes old `tool_result` blocks, which hold the outputs of earlier tool calls, from the conversation history once they have served their purpose. The conversation carries on with the stale material trimmed away.

It fits long conversations and agent loops where early results were useful at the time but are no longer relevant, like a test run from before the code changed. Add it once individual conversations run long enough for that to happen.